A news-digest company uses different Claude models for different jobs: `claude-haiku-5-5` for tagging, `claude-sonnet-5-6` for summaries and `claude-opus-5-6` for long analysis. The lead developer wants declined requests retried on another model and needs to know whether all three are covered.

They are. Client-side fallback, the beta SDK middleware (code that runs around each request) that retries a refused Messages API request on the next listed model, supports twelve models:

- `claude-fable-5-2`, `claude-fable-5-1`, `claude-fable-5`
- `claude-mythos-5-2`, `claude-mythos-5-1`, `claude-mythos-5`
- `claude-opus-5-6`, `claude-opus-5-5`, `claude-opus-5`
- `claude-sonnet-5-6`, `claude-sonnet-5-5`
- `claude-haiku-5-5`

To turn it on in Python, the developer passes `BetaRefusalFallbackMiddleware`, holding the chosen fallback models, in the client's `middleware` argument and sends requests through `client.beta.messages.create`. One such setting covers the requests that client makes through the beta Messages methods.